`consumer_terms_review_in_terminal` and `consumer_terms_accept_on_web` are `startup_failure_reason` values in the TypeScript Agent SDK, both requiring v0.3.334 or later. The field tells an application why Claude Code refused to start. `consumer_terms_review_in_terminal` means the signed-in user needs to run `claude` in a terminal to review the updated Consumer Terms. `consumer_terms_accept_on_web` means the signed-in user needs to accept the updated Consumer Terms at the claude.ai URL given in the result's `errors` array.